**Q: I changed files in my Claude Code plugin, but users still have the old copy. Could `version` be the cause? Also, can the plugin start switched off?**

It could. Once `version` is set in `.claude-plugin/plugin.json`, users stay on that version until you change the string. Three kinds of plugin aren't pinned by the field: one with a `command` source, one from a marketplace hosted on claude.ai, and one loaded in place from a marketplace that was added from a local path.

For your second question, use `defaultEnabled`. This boolean decides whether the plugin begins enabled when the user hasn't made that choice, and its default is `true`. To start disabled:

```json
{
  "name": "deploy-tools",
  "version": "1.2.0",
  "defaultEnabled": false
}
```